Yesterday's timing is not a usable baseline for today's experiment on a Claude API application. Between the two measurements, the time of day and the traffic load may differ, and either can shift latency. A valid comparison therefore re-times the existing setup alongside the change, on the same tasks and from the same client. The claude-api skill's `/claude-api latency-optimize` workflow fixes this as its second ground rule, "Compare within one run."